**Putting a service account into a workspace from Rust**

To attach a service account to a workspace, or to see which service accounts a workspace already has, a Rust program calls the endpoint `/v1/organizations/workspaces/{workspace_id}/service_accounts`. A `POST` there yields one `ServiceAccountWorkspaceMember`, and a `GET` yields a `Page<ServiceAccountWorkspaceMember>`. The Anthropic Rust SDK wraps the `POST` as `add(ServiceAccountAddParams)` and the `GET` as `list(ServiceAccountListParams)`, both reached through `client.organization().workspaces().service_accounts()`. The result types arrive once the call is awaited.

```rust
// params: ServiceAccountAddParams -> ServiceAccountWorkspaceMember
client.organization().workspaces().service_accounts().add(params).await;
```